**Skills in Claude Code**

Skills give Claude Code a reusable interface for complex multi-step workflows that run repeatedly. A skill is defined once in `.claude/skills/`. After that it can be invoked with `/skill-name`, or Claude can load it automatically when a task matches its description. Anthropic's subagents guide says skills fit well when certain actions run regularly, when different team members need access to the same complex operation, or when standardizing how tasks are performed across the team matters.